`stream.accumulated_message` is a helper in the Claude API Ruby SDK, available on the stream object returned by `client.messages.stream`. It waits for the end of the stream and then returns the accumulated message, meaning the message assembled from everything that was streamed. Fields such as `content` and `usage` are read from that message.

```ruby
stream = client.messages.stream(
  model: :"claude-opus-5-6",
  max_tokens: 64000,
  messages: [{ role: "user", content: "Write a haiku" }]
)

message = stream.accumulated_message  # waits for the end of the stream
```